An architecture diagram for a city-tour audio guide shows several boxes that call Claude, and the lead engineer has penciled "same secret?" beside each one. For the Claude API, the credential is chosen by where the code runs.

Writers testing scripts on their own computers use CLI sign-in with `ant auth login`. The CI job that regenerates tour text uses Workload Identity Federation, which suits CI, servers and clusters that have an identity provider, meaning a service that gives the workload a signed token saying what it is. The iPhone app uses App Attest, the method for iOS and macOS apps. The small rented server with no identity provider uses a Developer API key, and so does the third-party tool whose settings ask for a key.